**A review call about read access in a customer's EFS bucket**

A platform engineer and a customer's cloud administrator go through the review-only copy of the Amazon S3 Terraform setup file for Enterprise Frontier Safeguards (EFS). The administrator will later run the file from the **Connect storage** dialog box, which is the only one a customer runs.

**Administrator:** Can the transcripts role fetch a transcript after storing it?

**Engineer:** Its policy has no `s3:GetObject` statement. With the source identity `anthropic-efs-transcripts-removal`, which is a name the caller sets when assuming the role, it can list versions under `transcripts/*` and delete them permanently with `s3:DeleteObjectVersion`.

**Administrator:** What does the review role read?

**Engineer:** It reads and lists `review-cases/*` and `review-responses/*`, under any source identity except `anthropic-efs-review-removal`. It can write cases, using SSE-KMS with your bucket's key. It can neither write nor delete anything under `review-responses/*`.

**Administrator:** Does it read the summaries that it writes?

**Engineer:** Its `s3:GetObject` statement doesn't cover `review-summaries/*` or `review-notices/*`. Outside the removal identity, it only creates new objects there, because each write has to carry `If-None-Match` as well as SSE-KMS with your key. Case writes don't have the `If-None-Match` condition.

**Administrator:** The verify role has both get and delete actions. Where do they apply?

**Engineer:** That role serves "Test setup" and later checks. Its `anthropic-verify` policy allows `s3:PutObject`, `s3:GetObject`, `s3:GetObjectVersion`, `s3:DeleteObject` and `s3:DeleteObjectVersion` on probes under `verify/*` and `safeguards-data/verify/*`. Those prefixes are the only places where it writes or deletes. It can list versions there and read the bucket's configuration. It can also read inventory manifest files, a call that Anthropic did not make when the file was written.